A freelance developer keeps patching his client code because Model Context Protocol (MCP) servers return tool results in inconsistent ways. He has drafted an idea for changing the protocol itself and is about to send it off as a long message.

Changes to the MCP specification are put forward as a Specification Enhancement Proposal (SEP). His first step is to read the SEP guidelines, which describe the full process. After that he can open a new SEP, or add his view to one that already exists.

The roadmap last updated on 2026-11-16 advises authors to identify the priority area that their idea belongs to and raise it with the relevant Working Group, then bring that group's support along. SEPs inside a priority area get expedited review. Others are not rejected automatically, but they face a longer queue and a higher bar for justification.